**Q: Does datapack-builder want the direct or indirect method for cash flow, and what else goes on that sheet?**

The indirect method is preferred for operating cash flow. The datapack-builder skill, found in the Investment Banking plugin of Anthropic's financial-services repository, words this as a preference rather than a requirement. Tab 4 of its Excel data pack, the Cash Flow Statement, analyzes how cash is generated and used. After operating cash flow comes investing cash flow, which covers capex (capital expenditure), acquisitions and asset sales. Financing cash flow follows, covering debt issuance and repayment, equity and dividends. The tab also reports the net change in cash along with the beginning and ending cash balances.